**Ordering of `user.tool_confirmation` and `user.custom_tool_result`**

`user.tool_confirmation` carries a client's decision on a tool call, and `user.custom_tool_result` carries the result of a custom tool. With async tools in Claude Managed Agents (beta), a client can send these events while the session is `running`, and in any order across calls. One exception applies. For a custom tool call that needs confirmation, the confirmation has to be sent before the result. Sending the result first gets the request a 400 error.